**Opening steps of a workspace migration for customer tokens**

Refreshing customers' OAuth tokens too early can undercut a workspace move, because tokens issued before `auth.claude.com` sees the new setting may keep running in the old workspace. A Linked billing app (beta, Claude Platform OAuth) avoids this by waiting a few minutes after saving. The move itself begins with membership: the app's operator service account has to belong to the destination workspace. With that confirmed, the new default workspace is set on the **Client authentication** tab through **Change workspace** and **Save**.